Optional parameters are capped at 24 per request in structured outputs on Claude Mythos Preview and models numbered 5.5 or lower. The definition is mechanical: any parameter missing from its schema's `required` array is optional. One shared total covers strict tool schemas (tools with `strict: true`) and JSON output schemas together. As an example, four strict tools that each have six optional parameters use up all 24, although none of the four looks complex alone.